**Showing users the commands Claude ran**

A lab notebook product wants an activity panel listing each shell command Claude ran on experiment data and what it printed. The developer has been scraping this from Claude's prose.

Responses from the Claude API's code execution tool already hold it as structured blocks. A Bash command is a `server_tool_use` block, followed by a result block whose `tool_use_id` matches the call's `id`:

```json
{
  "type": "server_tool_use",
  "id": "srvtoolu_01B3C4D5E6F7G8H9I0J1K2L3",
  "name": "bash_code_execution",
  "input": {"command": "ls"}
},
{
  "type": "bash_code_execution_tool_result",
  "tool_use_id": "srvtoolu_01B3C4D5E6F7G8H9I0J1K2L3",
  "content": {
    "type": "bash_code_execution_result",
    "stdout": "data.csv",
    "stderr": "",
    "return_code": 0,
    "content": []
  }
}
```

The panel pairs blocks by ID and displays `input.command` beside `stdout` and `stderr`. A `return_code` of 0 means success. The inner `content` list has an entry for each file the command left in its output directory, `$OUTPUT_DIR`.